**Finding retired buckets for a Google Cloud project**

Four values describe each retired bucket in the example response of the Claude API's beta Update Google-Managed Project Data Controls endpoint: a name, an expiry timestamp, a project number and a region code such as `"us"`.

```json
{
  "bucket_name": "bucket_name",
  "expires_at": "2019-12-27T18:11:19.117Z",
  "project_number": "project_number",
  "region": "us"
}
```

These entries, with placeholder name and number here, fill the `retired_buckets` array. That array and a `type` field, set to `"disabled"` in the example, form `storage`, the object for the customer-owned storage control.